The standard `Anthropic` SDK client can call Claude in Amazon Bedrock, the Messages API on the `bedrock-mantle` endpoint, without the Bedrock-specific client class. Two settings redirect it. `base_url` takes `https://bedrock-mantle.{region}.api.aws/anthropic`, with `{region}` replaced by an AWS region, and `api_key` takes the Amazon Bedrock bearer token. This route handles bearer-token authentication only. In the Python example, `bearer_token` holds that token.

```python
from anthropic import Anthropic

client = Anthropic(
    base_url="https://bedrock-mantle.us-east-1.api.aws/anthropic",
    api_key=bearer_token,
)
```